**What happens to a tunnel's certificates at archival**

Certificates on an MCP tunnel that have not yet been archived do not need separate archiving when the tunnel is retired, because a single Claude API operation archives them together with the tunnel, with no way back. That operation is Archive Tunnel, `POST /v1/tunnels/{tunnel_id}/archive`. It sits in the research-preview Tunnels API, which needs `anthropic-beta: mcp-tunnels-2026-06-22` and can change with no deprecation period.